The three caching columns in Claude model pricing each name an operation on a prompt prefix, the opening portion of a prompt. "5m cache writes" prices writing a prefix to the 5-minute prompt cache. "1h cache writes" prices writing a prefix to the 1-hour prompt cache. "Cache hits and refreshes" prices reading a prefix back from the prompt cache, and the same read refreshes that prefix. On Claude Sonnet 4.6 the three rates are $3.75, $6 and $0.30 per million tokens.